**Q: `anthropic_rate_limits` in the Anthropic Terraform provider: how do I get only one kind of limit, and what kinds exist?**

Set `group_type`, an optional string argument that filters the returned entries by group type. It has six available values: "batch", "files", "model_group", "skills", "token_count" and "web_search".

The value "model_group" selects entries for families of models. The other five correspond to the Message Batches API, the Files API, the Skills API, the Token Count API and the Messages API web search tool. This block asks for the Files API entries only:

```hcl
data "anthropic_rate_limits" "files" {
  group_type = "files"
}
```